# Design note: a nightly support-queue triage agent on Claude Platform

**Goal.** An agent works through the support queue each night, calling tools many times and producing files as it goes.

**Options.** The Messages API gives direct access to Claude models and is strongest for single-turn responses and low-level control. Choosing it would leave three jobs with us: writing the tool loop (the cycle that runs tools and returns their results to the model), managing conversation history, and supplying our own sandbox (the environment in which work executes). Claude Managed Agents is a prebuilt agent harness on managed infrastructure, intended for complex, long-running agents.

**Decision.** We will use Claude Managed Agents, since triage is a long, multi-step job. Anthropic then operates the tool loop and any multiagent orchestration, and sessions hold the history and files for us.

**Sandbox.** Claude Managed Agents offers an Anthropic-hosted Linux container or a self-hosted sandbox. We will take the hosted container, as we have no reason to run our own.

**Model.** The first build uses Claude Opus 5.6 (`claude-opus-5-6`). If our evals, meaning tests of triage quality, fall short, we will raise effort first. Should they still miss at higher effort, we will move to Claude Fable 5.2 (`claude-fable-5-2`), the most capable model, at $8 per million input tokens and $40 per million output tokens.

**Note for teams reusing this design.** Any organization on zero data retention should review the data retention requirements before selecting either Claude Opus 5.6 or Claude Fable 5.2.